**Q: I'd rather not set extra environment variables. What does my Claude Code terminal session need so that my claude.ai skills just show up?**

Without the `CLAUDE_CODE_SYNC_SKILLS` environment variable, a terminal session on Claude Code v2.1.273 or later needs two things together: a `/login` sign-in with your claude.ai account, and feature-flag fetching. There is one exception to the second requirement. If fetching is off only because you set `DISABLE_TELEMETRY` or `DO_NOT_TRACK`, you can still sync on v2.1.341 or later, unless `ANTHROPIC_BASE_URL` also points at a host other than Anthropic's. Meeting both requirements doesn't guarantee a sync, because other conditions still block it, such as setting `ANTHROPIC_AUTH_TOKEN` or running in bare mode.